Every time Henrik searches Etsy for leather dog collars, other shops fill the first results and his handmade ones are nowhere. He wants to know what those sellers are writing, and whether his prices are far off theirs.

The learn-from-top-listings skill answers both questions. It is one of the skills in Keyword Research for Etsy, a Claude marketplace plugin, and it works from a search phrase. For that phrase it shows how the top Etsy listings write their titles and tags and what they charge, and it finds words for the seller's own product. The skill is intended for moments when a seller asks what ranks for a keyword. Henrik gives Claude his phrase, sees the leaders' titles, tags and prices, and gets wording suited to his own collars.